Quarter end is approaching, and a controls analyst at a listed electronics maker has to plan her SOX 404 testing, beginning with picking items to test for a revenue control. The sox-testing skill in the Finance plugin for Claude is built for that job. It generates SOX sample selections, testing workpapers and control assessments. The skill is used when planning quarterly or annual SOX 404 testing, or when pulling a sample for a control such as revenue, P2P, ITGC or close. She uses it for the revenue sample now and can return to it for the other control areas and for annual planning. All outputs of the Finance plugin should be reviewed by qualified financial professionals before use in reporting or filings.